The "What conflicts" section of the privacy-legal policy-monitor skill's direct query output (anthropics/claude-for-legal) handles cases where a proposed practice clashes with the privacy policy. It quotes the policy, describes what the practice does, and gives a resolution stating which of the two needs to change and why. According to the skill, usually either the practice adjusts to match the policy, or the policy gets updated to a defensible new position.